**Lowering or raising a cap without a 400 error**

A budgeted session in Claude Managed Agents (beta) can have its spend ceiling tightened as well as loosened. What decides whether the update passes is the amount the session has already consumed at public list rates, not the previous ceiling. A new figure that merely matches the consumed amount fails, because it has to exceed it. The failure is a 400 response reading `budget.max_list_cost must be greater than the session's consumed list cost`, and the field to correct in the update is `budget.max_list_cost`.